Publishing a brand-new plugin to a Claude Enterprise organization takes a single request, with no second step to add a version or choose what members receive. The plugin is owned by the organization, its first version is stored along with it, and that version is the one served to members. In the Plugins API this is `POST /v1/organizations/plugins`, which requires `write:plugins` and returns the plugin.